A contractor named Oyelaran inherited a .NET help-desk assistant full of hand-rolled code that switches to a backup path when a Claude request does not go as planned. The previous developer wrote it because their API provider offered no fallback handling on the server.

That gap is what a feature of `Anthropic.Foundry`, the Foundry package of the Anthropic C# SDK, was built for. Version 0.7.0, released on 2026-06-09, added a client-side fallbacks middleware, a component that handles fallbacks within the client rather than on the server. It was meant for API providers that do not support server-side fallbacks. The same release also added support for server-side fallbacks on refusal, so Oyelaran should first establish which kind of provider he has. If it lacks server-side support, the middleware from 0.7.0 is the feature to evaluate as a replacement for the custom code.